# Worked example: handling `/clear` in a TypeScript Agent SDK chat interface

A chat interface built on the TypeScript Agent SDK lets users type `/clear`. The session stays alive while its conversation is replaced, and the SDK signals this with `SDKConversationResetMessage`, whose `type` is `"conversation_reset"`. Within a `query()` call, `/clear` and its aliases are the only things that produce the message.

The required response is to mount an empty transcript under `new_conversation_id` and drop any cached session title:

```typescript
import { query } from "@anthropic-ai/claude-agent-sdk";

const transcripts = new Map<string, unknown[]>();
let cachedTitle: string | undefined;

for await (const message of query({ prompt: "/clear" })) {
  if (message.type === "conversation_reset") {
    transcripts.set(message.new_conversation_id, []);
    cachedTitle = undefined;
    console.log(message.trigger, message.user_message_uuid, message.timestamp);
  }
}
```

The handler resets without inspecting `trigger`. That optional field names what discarded the conversation, and its declared values are `"clear"`, `"plan_mode_exit"`, `"fresh_session"`, and `"onboarding"`. The transcript must be reset on every such message, even when `trigger` is missing or holds an unfamiliar value.

The other two logged fields are also optional. `user_message_uuid` is the `uuid` of the user message containing the `/clear`, which lets the interface tie the reset to that message. `timestamp` gives the time of the reset as an ISO 8601 string in UTC, and it is meant for display rather than for ordering messages. All three fields need Claude Code v2.1.281 or later.

The `if` check depends on the published typings, which declare `SDKConversationResetMessage` in Claude Code v2.1.203 and later. Before that version, `SDKMessage` referred to the type without a declaration, and narrowing on `type === "conversation_reset"` failed to typecheck when `skipLibCheck` was disabled.